Writing new findings to `review-responses/` has an effect only while an investigation request is still open. In the Enterprise Frontier Safeguards beta, you can replace a response file until Anthropic reads a valid one. A file written after the request has been closed is ignored, and it won't bring the request back to an open state. The state that marks this cutoff is a closed Safety Case, shown in the Safety Case file as `status.type` set to `closed`.